The confusion matrix sorts a classifier's results by true label and predicted label, separating correct and incorrect calls on positive cases from those on negative cases. For a classification task in a Claude-powered app, it is the natural family of eval metrics. Whenever the eval dataset contains labeled positives and labeled negatives, the grading should draw on this breakdown and should not be reduced to one pass-rate.